**Q: How does the Baseline step in Anthropic's single agent loop kit wrap up? Does it go straight into refactoring?**

It ends with a check-in to the person. The single agent loop kit (GitHub repository anthropics/single-agent-loop-kit) helps move a router-plus-subagents system toward one agent loop, and Step 1: Baseline scores that system as it is today. Once the score exists, the step closes with a message that uses the layout defined in the skill's `SKILL.md`. That message has three parts. Found reports what the baseline run showed and what the eval misses. Recommend proposes what to do next and estimates the tokens for it. Need asks the person one question. Changes to the system wait until that question is answered.